Two codebases, one task: a single Claude Managed Agents (beta) session can mount both GitHub repositories. Give each its address, its mount location and a token. One token value can serve both, but the field holding it, `authorization_token`, appears in every entry. In the PHP SDK this means writing one `github_repository` entry per repository in the `resources` argument of `$client->beta->sessions->create`.

```php
$token = 'ghp_your_github_token';

$session = $client->beta->sessions->create(
    agent: $agent->id,
    environmentID: $environment->id,
    asyncTools: ['type' => 'enabled'],
    vaultIDs: [$vault->id],
    resources: [
        [
            'type' => 'github_repository',
            'url' => 'https://github.com/org/backend',
            'mount_path' => '/workspace/backend',
            'authorization_token' => $token,
        ],
        [
            'type' => 'github_repository',
            'url' => 'https://github.com/org/frontend',
            'mount_path' => '/workspace/frontend',
            'authorization_token' => $token,
        ],
    ],
);
```